Two sets of dates matter when you issue the server certificate for a Claude Enterprise MCP tunnel. The certificate itself has to be inside its validity period, and the certificate authority (CA) that signed it can't have expired. That CA must also be added to the tunnel and not revoked, which together make it an active CA. The signature has to come directly from that active CA.